# Troubleshooting: a reminder assistant built on the Claude API

These entries cover three problems that Claude Academy's "Building with the Claude API" course identifies for an application that asks Claude to set reminders. The course describes them for Claude generally and names no model version. Every fix is a custom tool, meaning a capability that the developer builds and supplies for Claude to call.

**Symptom: Claude has today's date but cannot work from the exact time.**
Cause: Claude's time awareness is limited. It might know the current date, but not the exact time.
Fix: Build a "get the current date time" tool so that Claude can obtain both the date and the time precisely.

**Symptom: a reminder for many days ahead is calculated for the wrong date.**
Cause: Claude doesn't always handle time-based addition well, and the weakness shows especially when the target lies many days in the future.
Fix: Give Claude an "add duration to date time" tool. Claude is not perfect at this arithmetic, so a reliable tool should perform it.

**Symptom: Claude understands the request, but no reminder exists anywhere.**
Cause: In the course's project, Claude has no built-in mechanism for setting a reminder and does not know how to set one.
Fix: Supply a "set a reminder" tool that actually records the reminder in the system.

The three causes differ in kind. The first is missing information, the second is an unreliable calculation, and the third is an absent ability to act. A tool for one of them leaves the other two in place, so check each symptom separately.